The settings labeled "Workspace ID", "Workspace region" and "AWS API key" in Claude Desktop on 3P (third-party) are not among the Bedrock keys. Their managed-configuration names start with `inferenceAnthropicAws` and not with `inferenceBedrock`. The workspace ID is `inferenceAnthropicAwsWorkspaceId`, and the workspace region is `inferenceAnthropicAwsRegion`. The AWS API key is `inferenceAnthropicAwsApiKey`, a different key from the AWS bearer token `inferenceBedrockBearerToken`, and the only one of the three listed without an Admin Console badge.